**What were the Ask Aya beta results, and how many people were in the test?**

The beta for Ask Aya, the National Domestic Workers Alliance's support tool built on Claude, involved 35 English- and Spanish-speaking domestic workers. Anthropic's case study reports that 93% of them applied the advice Ask Aya gave, and 25% negotiated an increase in pay. Two further figures reflect what testers said about themselves: 61% felt more influence over their pay, and 50% felt more prepared to resolve conflicts with an employer. All four percentages come from that group of 35 testers.